**Step 0 of tres-rollup-rules: confirming scope**

Step 0 of the tres-rollup-rules skill, in the TRES Finance plugin for Claude Code, sets the scope of the search for rollup candidates. By default it covers all wallets and all non-spam asset classes, and the user may narrow either one. Optional clustering guidance is also accepted, with hints like "focus on gas fees" or "group ETH transfers by methodId". Claude is told to confirm the scope briefly and then begin.